A veterinary group's IT lead hands over a spreadsheet with two Slack values per clinic: the workspace ID and the front-desk channel ID. A developer has to fill in the matching identifiers that Claude's settings are stored under.

The Claude Tag API, in beta for Claude Enterprise organizations only, does this translation through filtered list requests:

- List Slack Workspaces accepts the query parameter `slack_workspace_id`.
- List Slack Channels accepts `slack_workspace_id`, which is required, and `slack_channel_id`.

For each row, the developer sends the workspace value to the first request and both values to the second. When every listed parameter is supplied and one item comes back, that workspace or channel is set up, meaning Claude Tag holds a settings record for it. The item carries the API's own ID, `slws_` for a workspace or `slch_` for a channel, which goes into the new column.